A junior analyst at an investment bank inherits a workbook of client figures. Names carry stray spaces, one country appears in three spellings of upper and lower case, totals refuse to add up, and some rows look repeated. She wants help tidying it before she builds anything on top.

The clean-data-xls skill is written for this job. It belongs to the financial-analysis vertical plugin in Anthropic's GitHub repository anthropics/financial-services, where a vertical plugin is a bundle of skills, slash commands and data connectors for one area of financial services. The skill cleans messy spreadsheet data in six ways: it trims whitespace, fixes inconsistent casing, converts numbers stored as text, standardizes dates, removes duplicates and flags mixed-type columns. It works on the active sheet or on a range that the user specifies.